**Q: Our data skill already exists, but marketing queries come back wrong. If I use data-context-extractor to fix it, it reads what we have before asking me anything about the gap, right?**

Right. Iteration Mode, the mode of the data-context-extractor skill (Data Analyst plugin, anthropics/knowledge-work-plugins) that improves an existing skill, starts with loading it. Claude asks you to upload the skill as a zip or folder, or locates it if it is already in the session, and reads SKILL.md and the reference files to see what is documented. Next it asks: "What domain or topic needs more context? What queries are failing or producing wrong results?" The common gaps listed are a new data domain (marketing, finance, product), missing metric definitions, undocumented table relationships and new terminology.